**Mailtrap MCP server: sending domain tools**

The Mailtrap MCP (Model Context Protocol) server, offered as a plugin in the Claude marketplace, provides four tools for sending domains on the Mailtrap email platform:

```
list-sending-domains
get-sending-domain
create-sending-domain
delete-sending-domain
```

The operations named in them are list, get, create and delete, and only the first tool uses the plural "domains".